Safety Cases that are still open need to be closed before a platform on Claude Platform archives the linked workspaces of an Enterprise Frontier Safeguards (EFS) customer in order to delete the user profile. The platform begins by stopping every request that carries the user profile ID. It then has the customer respond to the open cases and waits until they close. Timing matters because archiving detaches the bucket, and Anthropic might not read a response after that.